Complex, unstructured text input is a case where Claude suits support ticket classification better than traditional machine learning (ML). Claude's advanced language understanding lets it assign an accurate class from what a ticket says and from its context, with no reliance on strict ontological structures (rigid, formal arrangements of categories). Traditional ML models often have trouble with unstructured data, and they require extensive feature engineering, the work of designing the inputs a model learns from.